# Worked example: one team's upgrade with the code-modernization plugin

Suppose a team maintains a legacy calculation system and wants it on a newer version of the technology it already uses. The team works in Claude Code with version 1.0.0 of Anthropic's code-modernization plugin. The scenario is illustrative, while the behavior of each command comes from the plugin's changelog.

**Settling the rules.** Some of the rules extracted from the code are flagged. An engineer who knows the system gives a verdict on each one through `modernize-review`, which records it. Those verdicts are then read by the plan, by the build and by the tests.

**Making the move.** Because the technology stays the same and only its version changes, the team uses `modernize-uplift`. The command builds a catalog of what changes between the old and new versions and records a measured baseline. One pilot unit is migrated first. The rest follow by playbook.

**Checking the result.** Next the team runs `modernize-verify`, the plugin's independent proof. The tests are re-run from clean, the team's own canary is re-run, and the command tries inputs nobody used.

**Handling the numbers.** The system prints floating-point values, and in this example some of them differ slightly after the upgrade. The plugin can compare such output within a tolerance, which is a margin inside which two values count as matching, provided that the tolerance is declared and justified. The team declares one and gives its reason. Any masks and approvals involved are listed in the comparison result.